**Every config check I can think of passes, and the thing still doesn't work. What does Anthropic's On-Call Kit suggest at that point?**

Stop re-checking the configuration and read what actually arrives at the receiver. The deploy-rollout triage reference in the On-Call Kit (anthropics/oncall-kit) builds this around a "paper checks" table, which it calls the signature move: list everything that should make the system work, then verify each item. In its fictional webhook incident, four checks all passed. The webhook URL was in the config template, the receiver endpoint was up, the receiver's auth config listed the deploy system's service account, and the last template apply had succeeded. Zero deliveries were observed anyway. An all-green table beside a broken system is the signal to look at real traffic, and in that example the receiver's access log held the answer.